The `params` of a Message Batch request in the Claude Ruby SDK take hashes and won't take a `BaseTool` class or a `BaseModel` class. A developer who has already defined such a class doesn't need to rewrite its schema by hand, because calling `.to_json_schema` on the class returns it.

```ruby
schema = InvoiceSummary.to_json_schema
```

`InvoiceSummary` stands for a class defined in the application. The resulting schema goes into the hash supplied in `params`, in place of the class itself.